**Claude's WebFetch is blocked on a PDF link. Can PDF Tools get the file?**

PDF Tools, a plugin for Claude Desktop and other local MCP hosts, can fetch PDFs from HTTP(S) URLs and bring them to your local machine, and its Claude marketplace listing says this includes cases where Claude's WebFetch is blocked. Once downloaded, the PDF can be opened immediately in the plugin's viewer. From there you can fill it, sign it, manage its pages, extract its content or have it analyzed.